**`user_profile_already_linked` enforces a one-connection limit**

`user_profile_already_linked` means a link attempt collided with an existing connection, the record tying a customer's Claude organization to one of the app's user profiles. In Claude Platform OAuth linked billing (beta), an organization can have just one connection to an app at a time, and so can a profile. The start of `error_description` gives the cause: `This organization already has an active connection` (linked through another of the app's profiles) or `This user profile already has an active connection` (the sent profile is linked to another organization).